Retained Claude prompts and responses under Enterprise Frontier Safeguards (EFS) sit in storage that the customer controls, so that storage has to be configured. A platform serving end customers on Amazon Bedrock doesn't follow the Claude Platform storage steps. It takes the key's ARN, the bucket's ARN and the ID of the account that owns the bucket, and saves them on each project with `aws bedrock put-project-data-retention-storage`. The setup runs through AWS.